Dynamic client registration on a tunneled MCP connector in Claude Enterprise draws its scopes from the MCP server. Claude registers the scopes that the server's `401` response names. If the `401` names none, Claude registers those in `scopes_supported` of the protected-resource document. Each entry in **Requested scopes**, the **Tunnel OAuth configuration** field for the scopes that Claude asks for at sign-in, has to be among them. Use your own OAuth client when one isn't.